An iOS Simulator pane with no device on it, in Claude Code Desktop on macOS (where the pane is a public beta), can mean two things. When Xcode or its simulators aren't installed, you see a list of setup steps, each checked off as you finish it. Otherwise, you need to connect a simulated device: click **Attach simulator**, or use the arrow beside it to choose a particular device, which boots if it was shut down.